**Q: Our marketing team has a style guide and finance has its own way of building models. I thought Skills were only Anthropic's Excel and PDF stuff. Can Claude learn our way of doing things?**

Skills aren't limited to Anthropic's set. Alongside the Anthropic-managed Skills (`xlsx`, `pptx`, `pdf`, `docx`), Claude supports custom Skills, which are user-defined Skills for specific workflows. Brand guidelines and financial models are typical examples, so both of your teams' cases fit.

A custom Skill is a way to package organizational knowledge such as company workflows and best practices. Like any Claude Skill, it bundles instructions, executable code and resources, and Claude loads the full contents when the Skill is relevant to a task.